Reports from a railway-heritage magazine's research agent feel slightly thin with Claude Fable 5.1 at `low` effort, and the developer is about to jump straight to `high`. Anthropic's November 3, 2026 measurements on DeepResearch Bench II, a benchmark for research agents, point to a cheaper step first.

On the 44 tasks that every setting answered and the judge fully graded, Fable 5.1 at `medium` gained 1.9 points over `low` (95% interval 0.6 to 3.1), raising the cost per task from $3.85 USD to $4.77 USD. At `high` the gain over `low` was 2.3 points (1.3 to 3.3), for $6.10 USD per task. Most of the improvement therefore arrived at `medium`.

He sets effort to `medium`, reruns a sample of article topics, and moves to `high` only if the editors still find gaps.